**We show a human approval prompt for risky desktop actions between Claude's turns, figuring each turn is one action. Is that the right place for the gate?**

Move it down to the level of individual blocks. One turn is not necessarily one action with Claude's computer use toolset (`computer_toolset_20260801`): Claude can return a batch action, meaning several `tool_use` blocks in a single response, and that batch can finish a multistep operation before the turn is over.

A check that fires only between turns could therefore come after the consequential step has already run. Put the confirmation check inside the code that walks through the blocks, so that it happens before each one executes. That way a consequential action sitting second or third in a batch is caught just as reliably as one that comes first.